# The `compaction` block in the Claude Messages API

With threshold compaction, a beta feature enabled by the `compact-2026-01-12` header and a `compact_20260112` edit, the Messages API summarizes a conversation when its input tokens reach a configured threshold. The summary is delivered in a dedicated content block of type `compaction`.

**Position and shape.** The block comes first in the assistant response's `content` array. Ordinary blocks, such as `text`, follow it:

```json
{
  "content": [
    {
      "type": "compaction",
      "content": "Summary of the conversation: The user requested help building a web scraper..."
    },
    {
      "type": "text",
      "text": "Based on our conversation so far..."
    }
  ]
}
```

**Effect on later requests.** Once a request contains a `compaction` block, the API disregards every content block positioned before it. A developer may leave the old messages in the list and let the API remove them, or may trim the list by hand so that it begins at the block. When async tools are in use, only leaving the messages in place is always safe.

**Repeated compaction.** Conversations that run long enough may be compacted several times. Among the resulting blocks, the last one reflects the final state of the prompt: its summary replaces the content that precedes it.

**What happens to thinking.** Thinking blocks that came before a `compaction` block are not carried forward. The summary is therefore the model's entire record of that earlier work. Anyone who replaces the default summarization prompt through the `instructions` parameter should state what the summary has to retain.

**The empty case.** A summary is not always produced. The block's `content` is then `null`, the API ignores the block, and no compaction takes place, so the original messages must stay in the conversation.